**Glossary: six prompt caching terms for the Claude API (TypeScript SDK)**

**`cache_control`.** The field that switches prompt caching on in a `client.messages.create` request. Its basic value is `{ type: "ephemeral" }`, and that value is identical in both caching styles below. The style is decided by where the field is written.

**Automatic caching.** The recommended style. A single `cache_control` field goes at the top level of the request, as a sibling of `model` and `messages`.

**Manual caching.** The style for fine-grained control. The developer attaches `cache_control` to specific content blocks, such as a text block of the system prompt.

**TTL (time-to-live).** The lifetime of a cache entry. A content block marked `cache_control: { type: "ephemeral" }`, with `ttl` left out, gets 5 minutes. Writing `cache_control: { type: "ephemeral", ttl: "1h" }` on the block extends that to 1 hour.

**Prefix match.** The rule by which caching works. If any byte in the prefix differs, wherever it lies, all content after that byte is invalidated. Three architectural concerns come from this rule: a frozen system prompt, a deterministic order for tools, and a deliberate place for volatile content.

**Silent invalidator.** A change that breaks the cache without notice. Typical ones are `Date.now()` or a UUID in the system prompt, non-deterministic key ordering, and a tool set that varies between requests.

The same value in its two positions:

```typescript
// Automatic: a property of the request
const auto = await client.messages.create({
  model: "claude-opus-5-6",
  max_tokens: 16000,
  cache_control: { type: "ephemeral" },
  system: "You are an expert on this large document...",
  messages: [{ role: "user", content: "Summarize the key points" }],
});

// Manual: a property of one content block
const block = {
  type: "text",
  text: "You are an expert on this large document...",
  cache_control: { type: "ephemeral" },
};
```